Tree-like branching forms can come from L-systems or recursive subdivision, with golden ratios constraining slightly randomized branches and line weights diminishing at every level of recursion. That recipe is the example philosophy "Recursive Whispers". Bright nodes and voids come from a different recipe, in which grid-placed particles carry sine-driven phase values that interfere constructively or destructively with those of nearby particles, and it is named "Quantum Harmonics". The algorithmic-art skill in Anthropic's anthropics/skills repository presents both as examples for p5.js generative art.